**Q: What communication principles are built into the /draft-response skill of Anthropic's customer-support plugin?**

The skill lists seven core principles under its customer communication best practices:

1. Lead with empathy.
2. Be direct.
3. Be honest.
4. Be specific.
5. Own it.
6. Close the loop.
7. Match their energy.

"Be direct" means getting to the point because customers are busy, an approach the skill calls bottom-line-up-front. "Be specific" calls for concrete details, timelines and names in place of vague language. In the seventh principle, "their" refers to the customer, so the reply should respond to how the customer is feeling.